On a train with patchy Wi-Fi, consultant Dmitri tries to adjust his spend limit, and Claude Code shows only `Could not update your spend limit`, with no explanation after it. He wonders what was wrong with his number.

Possibly nothing. Claude Code shows this generic form when a failure, such as a dropped connection, comes with no reason from the server. Dmitri should retry, because the failure may be transient, and turn to his claude.ai billing settings in the browser if it keeps failing.

The version affects the wording. Before v2.1.216, Claude Code showed the generic form for every failure. On v2.1.327 or later, when the attempted change is removing the limit, the generic form starts with `Could not remove your spend limit` instead.